Builders looking for guidance on prompting Claude Opus 4.6 in production can get a practical prompting guide from Anthropic and hear how two customer teams, at Shortcut and at Hex, reason about prompting strategy at scale. Both are offered in the on-demand Anthropic webinar titled "Building Products on Claude Opus 4.6 — A Customer Success Story with Shortcut and Hex."